**A progress report loses the conversation**

An audio-mastering agent launches a ten-minute render, tells Claude that the job is still going, and keeps discussing the track order. Since the team began sending only new messages, some of these turns return a 404.

Two Claude API features meet here: async tools, which report unfinished work through a `tool_result` block with `status: "running"`, and message threads (beta, header `message-threads-2026-08-12`). Threads don't support async tools in some cases. A continue request can return a 404 when it sends a `tool_result` with `status: "running"`, or when it sends a later block for such a call. This doesn't happen on every such request, so code should expect it without assuming it. For a 404 `thread_not_found`, replay: send the complete conversation, including the new messages, with `system`, `tools`, and `"thread": {"type": "create"}`.